A `container_upload` block carries the `file_id` of a file uploaded through the Files API, so that the Claude API's code execution tool can analyze it. The block sits in the user message's content next to the text prompt, and the request must also include the code execution tool. In the Python SDK:

```python
from pathlib import Path
import anthropic

client = anthropic.Anthropic()
file_object = client.files.upload(file=Path("data.csv"))

response = client.messages.create(
    model="claude-opus-5-6",
    max_tokens=4096,
    messages=[{
        "role": "user",
        "content": [
            {"type": "text", "text": "Analyze this CSV data"},
            {"type": "container_upload", "file_id": file_object.id},
        ],
    }],
    tools=[{"type": "code_execution_20250825", "name": "code_execution"}],
)
```